**Why do my requests carry two `anthropic-version` values?**

Our interceptor sets the API version itself. It worked on v2 of the Claude Java SDK, but on the release for API version `2026-10-21` the header has two values:

```java
request.toBuilder()
    .putHeader("anthropic-version", version)
    .build();
```

**Answer:** The default `anthropic-version` header is already on the request when your interceptor runs, because the client now adds it beforehand. In v2 the backend added it after the interceptors. As a result, `putHeader` places your value next to the default. Switch to `replaceHeaders` to set your own version:

```java
request.toBuilder()
    .replaceHeaders("anthropic-version", version)
    .build();
```